Step four of a bookshelf build goes wrong, and a customer tells a furniture-assembly helper, "The holes you mentioned don't line up." The helper has no idea which holes. Its backend sends Claude only the newest message, on the assumption that the server kept the earlier ones.

The Claude API is stateless: an ordinary request is answered from what it contains. The application therefore stores the conversation history and sends all of it each time. The exception to resending the full history is using a message thread. In the Anthropic Python SDK, the history travels in `messages`:

```python
response = client.messages.create(
    model="claude-opus-5-6",
    max_tokens=16000,
    messages=[
        {"role": "user", "content": "How do I attach the back panel?"},
        {"role": "assistant", "content": "Match its corner holes to the side boards."},
        {"role": "user", "content": "The holes you mentioned don't line up."},
    ],
)
```